The lot on a shipment or a receipt is one of the inputs that the Claude for Manufacturing plugin cannot get from Infor M3, because it is not in the output of either the shipment call or the receipt call. The plugin does read on-hand lots and lots on work orders. What shipped by lot, or came in by lot, is treated as **unverified** until it is confirmed.